**`run init first` during MCP tunnel certificate renewal**

`run init first` in a renewal log means setup has to run before the server certificate of a Claude Enterprise MCP tunnel can be renewed. `setup did not finish the change to a new CA` gets the same treatment. Who created the certificate authority (CA) decides how: run setup with a new token if the setup component created it, or run setup again without a token if you did. Then repeat the renewal, which skips when setup has issued a new certificate.